The lesson that follows "A closer look at Delegation" in Claude Academy's AI Fluency Framework Foundations course introduces a multi-step project. Learners select a project that interests them, define their vision for it, break it down into tasks, and create a delegation plan that strategically divides the work between themselves and AI. They keep working on the same project through the rest of the course, using it to apply all the AI Fluency competencies.